**Coming from `curl -H`, what's the equivalent for adding my own headers in the `ant` CLI?**

Set the `ANTHROPIC_CUSTOM_HEADERS` environment variable. The `ant` CLI adds its contents to Claude API requests as HTTP headers. Each header is written as `Name: value` on a line of its own:

```bash
ANTHROPIC_CUSTOM_HEADERS="X-Team: docs
X-Environment: staging" ant models list
```

A typical reason is a proxy or gateway between the CLI and the API that requires a header.

Two limits apply. The variable needs the latest version of `ant`. On Claude Models on Google Cloud (Anthropic managed), the CLI ignores the variable, so custom headers are not available there.